Version two of a grant-writing assistant asks nonprofits for a wider permission than version one did. Its callback code saves the returned tokens but treats the stored connection ID as permanent and never updates it.

That assumption breaks under Linked billing, the beta Claude API feature that connects a customer's Claude organization to one of your user profiles so that the customer pays. Suppose a nonprofit linked with `billing:attribution` and now approves with `offline_access` added. Because the scopes differ, the code exchange ends the earlier connection together with its OAuth tokens and creates a new connection with a new ID.

Update the handler to store both the new connection ID and the new OAuth tokens. Plan for failure as well: after a 5xx response on this exchange, the earlier connection might already have ended, and requests billed to the customer are refused until a new exchange succeeds.